Near the end of a full onboarding into TRES Finance, 3rd-party addresses are extracted from transactions, labeled and imported back into TRES, and transaction aggregation is set up for high-volume wallets. These tasks appear as Export Unidentified Addresses (step 6), Import Contacts (step 7) and Rollup Rules (step 8) on the roadmap that the tres-onboarding skill in the TRES Finance plugin for Claude Code presents to the user.